**What changed during one afternoon**

A bakery chain's ordering agent began suggesting odd flour quantities on March 15. The operations engineer, Farid, suspects that one of its stored notes was edited between noon and 6 p.m. UTC, and he doesn't want to download the entire history and sort it by hand.

The beta List Memory Versions endpoint on Amazon Bedrock, which lists recorded changes in a Managed Agents memory store, filters by time with two date-time query parameters. `created_at[gte]` returns versions created at or after the given time, and `created_at[lte]` returns versions created at or before it. Both bounds are inclusive, so a version written exactly at 12:00:00 or 18:00:00 is part of the result.

```
GET /anthropic/v1/memory_stores/{memory_store_id}/memory_versions?created_at[gte]=2026-03-15T12:00:00Z&created_at[lte]=2026-03-15T18:00:00Z
```